**What Claude Code 2.0.20 added**

Version 2.0.20 of Claude Code sits in the changelog between 2.0.19, which began auto-backgrounding long-running bash commands, and 2.0.21, which added an interactive question tool. Its release notes list exactly one change. Anyone checking which Claude Code version first handled skills will find it here, because that one change was support for Claude Skills.